FreshTrak, the pantry platform made by Mid-Ohio Food Collective, serves 35,000 families a day on average across the country, according to Anthropic's case study of the food bank. That amounts to more than 12.5 million household visits a year. The case study also states that every neighbor (the Food Collective's word for a person it serves) who arrives through a physician's referral is enrolled in the food Farmacy, its program for patients referred by partner health systems, before walking in.